Connectors in Claude Cowork let Claude work directly with a user's systems, which makes it more powerful. The user adds one connector for each tool that Claude should use. In a competitive teardown, for instance, that could mean adding connectors for Figma, Miro and Google Drive. Permissions and access remain under the user's control.